**Q: TypeScript Claude Agent SDK: minimal way to run a prompt with a custom tool and log only the final answer?**

Iterate over `query`, imported from `@anthropic-ai/claude-agent-sdk`, with `for await`. Here `weatherServer` is an in-process MCP server built with `createSdkMcpServer` that contains a `get_temperature` tool. Registering it under the key `weather` in `mcpServers` makes the tool's fully qualified name `mcp__weather__get_temperature`, and listing that name in `allowedTools` pre-approves its calls. To get only the answer, log `message.result` when the message's `type` is `"result"` and its `subtype` is `"success"`.

```typescript
import { query } from "@anthropic-ai/claude-agent-sdk";

for await (const message of query({
  prompt: "What's the temperature in San Francisco?",
  options: {
    mcpServers: { weather: weatherServer },
    allowedTools: ["mcp__weather__get_temperature"]
  }
})) {
  if (message.type === "result" && message.subtype === "success") {
    console.log(message.result);
  }
}
```